# Sorting a 400 response that mentions a thinking signature

Claude models with preserved thinking, such as `claude-opus-5-6` and `claude-haiku-5-5`, run a prefix check on each thinking block sent back to the Messages API: the content before the block must be unchanged since Claude produced it. A failure can arrive as a 400 error, and sorting it takes three questions.

**Is it the prefix check error?** The error type can't answer this, since `invalid_request_error` is the type of every 400, and this error has no `error.details.error_code`. The usual advice against matching error text is set aside here. Look in `message` for "The block is bound to a different conversation" and nothing more, because the surrounding text, including the sentence on what changed, can be reworded.

Messages without that phrase are other problems, which `prefix_mismatch_behavior` might not clear: one that stops at "Invalid `signature` in `thinking` block", one saying "cannot be modified", one about `budget_tokens`, and one about `temperature` or a prefilled reply.

**What changed?** The edit sits before the first block the API names. Where the API can tell, the message identifies it: `system`, `tools`, the first message or block that differs, missing or new content, or an earlier thinking block that is absent or out of order. When nothing is named, or no error came, begin from a `prefix_binding_mismatch` entry or a rise in output tokens.

**Did the beta header arrive?** A request without it gets an added sentence:

```text
That setting requires the `thinking-binding-controls-2026-08-01` value in the `anthropic-beta` header.
```

If your code sent the header and this still appears, a proxy or library might have removed it. An error ending `block_binding: Extra inputs are not permitted` means the same, or that thinking is off. The original error recurring after a switch to `"drop_block"` shows that the setting never reached the API.